**Finding out which lines Claude Code is about to read**

Sometimes Claude Code asks for only part of a file, such as 200 lines starting at line 40. A PreToolUse hook, the handler that fires before a tool call, can see that range: the starting line number comes as `offset` and the line count as `limit`. Both numbers are optional, so a hook should not assume they exist. The file itself is named by `file_path`, which is always absolute and has backslashes on Windows. This is the `tool_input` of the `Read` tool.

```json
"tool_input": {
  "file_path": "/path/to/src/app.ts",
  "offset": 40,
  "limit": 200
}
```